An organization with Zero Data Retention (ZDR) cannot assume that Claude Code's default model on most plans is open to it. Using that model without data retention takes Anthropic's confirmation of eligibility, limited to the organization's own internal use, plus acceptance of any required terms. Otherwise data retention is required, since the model, Claude Opus 5.6, is a Covered Model. Organizations can ask their Anthropic account team whether they qualify.